**Any way to get just the group-level Plugin settings server-side instead of filtering in my script?**

Yes, through the optional `target_type` query parameter on List Plugin Installation Settings, an endpoint of the Plugins API for Claude Enterprise organizations. It takes one of two values: `rbac_group` returns only RBAC Groups' settings, and `organization` returns only the organization-wide setting.

```bash
curl "https://api.anthropic.com/v1/organizations/plugins/$PLUGIN_ID/installation_settings?target_type=rbac_group" \
    -H 'anthropic-version: 2026-10-21' \
    -H "Authorization: Bearer $ANTHROPIC_API_KEY"
```

Without `target_type`, the list holds both kinds. If you filter on `organization`, remember that the organization-wide setting is absent while the Plugin inherits its marketplace's default.